The Message Batches API requests per minute (RPM) limit on Claude Platform applies to all API endpoints and depends on the organization's usage tier:

| Tier | Maximum RPM |
| --- | --- |
| Start | 1,000 |
| Build | 2,000 |
| Scale | 4,000 |

It belongs to the Message Batches API's own set of rate limits. That set is shared across all Claude models, so there is no separate figure per model.